**What an educator can expect AI to do well today**

Handling many different kinds of tasks is one strength. Being aware of the conversation it is taking part in is another, and connecting with tools outside itself is a third. These three abilities (versatility, conversational awareness and external tool connection) are among the present-day capabilities of generative AI, as taught to teachers in Claude Academy's course AI Fluency for K-12 Educators. Generative AI here means AI that produces new content instead of only retrieving or analyzing existing data.